"How long will the masonry take?" a client asks Antonio, who plans jobs for a contractor in Naples. He knows what the work is worth and would like a duration he can justify with figures.

The `cronoprogramma` skill in the Plintify plugin for Claude builds the works schedule the way a designer or a contractor does, and it derives durations from labour. The first step is to compute man-days, called uomini-giorno:

```
uomini-giorno = importo × incidenza ÷ costo giornaliero dell'operaio
```

Here importo is the amount of the work, incidenza is the labour incidence, and costo giornaliero dell'operaio is the worker's daily cost. Antonio multiplies the amount by the incidence and divides by the daily cost. The duration (durata) is then worked out starting from those man-days.